The general counsel of a furniture maker is deciding whether to sue a supplier that never delivered, and she wants the pieces of proof listed. The claim-chart skill in Anthropic's claude-for-legal Litigation Counsel plugin offers a baseline for breach of contract, drawn from the Restatement (Second) of Contracts and CACI 303, a California pattern jury instruction. Its five elements are existence of a contract, the plaintiff's performance or excuse for nonperformance, the defendant's breach, causation, and damages. Two caveats apply. Some jurisdictions split formation into offer, acceptance, consideration and mutual assent, and require these to be pleaded separately. The statute of frauds may also add a writing requirement for certain contract types, but that is a defense and not part of the prima facie case. Her jurisdiction's instruction or statute controls over this baseline.